**I assumed a batch had to be uniform, so I'm splitting my photo prompts, chat follow-ups and plain questions into separate batches. Is that necessary?**

It isn't. One batch in Anthropic's Message Batches API can hold different kinds of Messages requests side by side. The Claude Cookbook's Python example from October 8, 2024 builds a list of four unlike requests: a plain question about quantum computing, an image analysis of a mountain landscape, a request with a system prompt, and a multi-turn conversation about DNA. All four go out in a single call:

```python
response = client.beta.messages.batches.create(requests=batch_requests)
```

Here `batch_requests` is that list, and each entry has its own `custom_id` label and its own `params` object, so every request specifies its own messages and settings.